Marisol coordinates programs at a small food pantry, and every question about giving sends her through the same routine: open the fundraising system, export a spreadsheet, filter it, and paste the result back into the document she was writing. She wants to ask the question in plain language and keep working.

Her pantry raises money on Givebutter, and the Claude marketplace lists a Givebutter app made for this kind of work. The app connects a Givebutter account to Claude so that a nonprofit team can work with its fundraising data conversationally. The listing puts the benefit as "no exports, no dashboards, no switching tabs." To set it up, Marisol uses the Add to Claude button on the Givebutter listing and connects her organization's Givebutter account. After that, she types her questions to Claude.